**Q: I just hit my weekly cap on my paid Claude plan. If I upgrade now, am I still stuck until the reset?**

No. When you upgrade, the new plan's limits apply right away. Upgrading is one response to reaching a usage limit, and waiting for the reset is another. Both apply whether you hit a weekly limit or the session limit, the one that resets every five hours.

If you'd rather wait, Settings > Usage shows your next weekly reset time, and it lists the time remaining on the five-hour limit under Current session. With usage credits enabled, your work continues on those credits instead of stopping.